To get the complete task lifecycle of the Tasks extension in the Model Context Protocol (MCP), where a tool call can return a task handle that the client polls with `tasks/get`, two conditions are paired. The protocol version is `2026-06-30`, and the client declares the `io.modelcontextprotocol/tasks` capability. Version `2025-11-25` does not define the extension, and the legacy `tasks.*` capability does not count as declaring it. SEP-2663, created on 2026-04-27, labels the working pairing the canonical case.